**List Events (Amazon Bedrock): a signed curl request**

List Events for Claude Managed Agents on Amazon Bedrock (beta) returns a session's events from `/anthropic/v1/sessions/{session_id}/events`. The request is signed with AWS SigV4 for the `bedrock` service in the chosen Region. It sends the header `anthropic-version: 2026-10-21` and the beta header `anthropic-beta: managed-agents-2026-04-01`, along with the AWS session token.

```bash
curl https://bedrock.$AWS_REGION.amazonaws.com/anthropic/v1/sessions/$SESSION_ID/events \
    -H 'anthropic-version: 2026-10-21' \
    -H 'anthropic-beta: managed-agents-2026-04-01' \
    --aws-sigv4 "aws:amz:$AWS_REGION:bedrock" \
    --user "$AWS_ACCESS_KEY_ID:$AWS_SECRET_ACCESS_KEY" \
    -H "x-amz-security-token: $AWS_SESSION_TOKEN"
```